**I added a cost code today, yet `created_at` shows an old date and `archived_at` isn't null. Bug?**

That's expected. The value was already on the project tag key's list, and the beta Admin API for Claude Enterprise project tags returns an existing value unchanged, which makes the request safe to repeat. The response is a `project_tag_value` object like this one for a value that isn't archived:

```json
{
  "type": "project_tag_value",
  "project_tag_key_id": "tkey_011CApj74oBi3YEPAowfXi4W",
  "value": "CC-4410",
  "created_at": "2026-12-01T17:15:42Z",
  "archived_at": null
}
```

A timestamp in `archived_at` in place of `null` tells you that the value is archived. Because the object comes back unchanged, repeating `client.beta.organization.apps.project_tag_keys.values.create` in the Python SDK leaves it that way, so have your code inspect that field after each call.